**Q: I got status 14 from Zoom RTMS. That's one of the "this stream type isn't supported" errors, right?**

No, that group ends at 13. Code 14 is `STATUS_MEDIA_TYPE_INVALID_VALUE`, which means an invalid media type value.

The RTMS reference in the partner-built Zoom plugin for Claude lists the not-supported codes of the `RTMS_STATUS_CODE` enum as 9 to 13, one for each stream type:

- 9 `STATUS_MEDIA_TYPE_AUDIO_NOT_SUPPORT` is for audio.
- 10 `STATUS_MEDIA_TYPE_VIDEO_NOT_SUPPORT` is for video.
- 11 `STATUS_MEDIA_TYPE_DESKSHARE_NOT_SUPPORT` is for screen share, which the name calls deskshare.
- 12 `STATUS_MEDIA_TYPE_TRANSCRIPT_NOT_SUPPORT` is for transcript.
- 13 `STATUS_MEDIA_TYPE_CHAT_NOT_SUPPORT` is for chat.